**Dxdocs in the Dx Xaf plugin**

Dxdocs is one of the items included in Dx Xaf, the Claude marketplace plugin for DevExpress XAF (eXpressApp Framework). The plugin's listing describes Dxdocs by its connection: it connects to `api.devexpress.com`. Dxdocs appears under the "What's included" heading, ahead of the plugin's skills such as `devexpress-xaf-appearance` and `devexpress-xaf-controllers`.